Step 2b, Portfolio Analytics, is the risk step of the portfolio-rebalance-review skill in Anthropic's Claude for Financial Advisors plugin. The drift table from Step 2 shows where a household sits against its reference, and Step 2b reports how much risk that position carries and what happens to it under stress. It supplies the volatility and stress-test reads that advisors ask for by name. These results are added on top of the portfolio platform's own figures pulled in Step 1 and never replace them.